**How long should an eval audit report be? I'm reviewing an eval used to pick a Claude configuration and could list every place it departs from best practice.**

Keep it to the handful of issues that matter for the decision the eval's owner is making, which in your case is the choice of configuration. Listing every deviation from an ideal buries the important findings among the trivial ones. Start from the decision and ask which findings bear on it. Problems likely to make the numbers actively misleading, such as a noise floor larger than the effect being sought, go first. Avoid a preachy tone as well: the owner usually has constraints or deliberate trade-offs that explain many of the departures you could list.